`value` is a read-only Number in `items.limits` of the Anthropic Terraform provider's `anthropic_workspace_rate_limits` data source. It is the workspace's value for the limiter type, such as `requests_per_minute`. When `source.type` is `workspace`, `value` is the workspace-level override. In any other case it is the organization's value.